A franchise of dog-grooming salons opens locations often, and each one gets its own workspace for a booking helper. The platform engineer wants an unattended job, rather than a person, to create those workspaces.

Workspaces are organization resources. On the Claude API, the Anthropic Terraform provider can manage organization resources through a Workload Identity Federation profile when two conditions both hold:

1. The profile's federation rule grants the `org:admin` scope. The engineer creates this rule in the Claude Console.
2. The rule targets a service account whose `organization_role` is `admin`. The default role, `developer`, is not enough.

Meeting only one condition falls short, because a token receives only what the rule's scope and the account's role both allow. Even with both in place, the access stays within federation's documented permissions and constraints, so the engineer checks those for each resource the job should manage.